**Who handles subscriptions bought in Claude for iOS and Claude for Android**

Claude for iOS and Claude for Android each handle a Pro, Max, or Ultra subscription on the device itself. When the plan was bought through Claude for iOS, the subscription and its payment are handled directly on the iOS device. When it was bought through Claude for Android, both are handled directly on the Android device. Cancellation follows the instructions for whichever of the two apps was used to subscribe.